**The worker's credential in a self-hosted sandbox**

The worker's credential in a self-hosted Claude Managed Agents (beta) sandbox allows any code that can use it to send a custom tool's result. For a session with async tools, where the agent calls tools from scripts, this limits what a result can tell you. It cannot prove that a person approved the step, since code in the sandbox might have sent it with that credential.